**What's the "technology in transition" framing in The 2026 State of AI Agents Report?**

Anthropic used that phrase for the picture that emerged from its late-2025 survey with the research firm Material, and it described three movements in how organizations used AI agents. The first ran from task automation to strategic impact. The second ran from single-function pilots to cross-functional deployment. The third ran from incremental efficiency to what the report called "fundamental shifts in how work gets done." This framing is Anthropic's own reading of the responses from over 500 technical leaders in the United States.